Right after a cleanup script ran, a genealogy site showed a puzzling split. The family-tree research jobs started that morning were still working, yet no new job could be started on the same container setup.

The script had archived the site's environment in Claude Managed Agents. An environment is the reusable configuration template for an agent's containers, and creating a session requires an `environment_id`. After `POST /v1/environments/{id}/archive`, existing sessions continue to run, while new sessions cannot reference the archived environment. Both halves of the symptom follow from that rule.

The morning's jobs need no rescue. For new jobs, the developer has to pass the `environment_id` of an environment that is not archived, creating one with `POST /v1/environments` if none exists. Reversing the script's action is not possible, because the archived environment is read-only and there is no unarchive.